A florist network's card-message writer will be swamped the week before Mother's Day. Its developer opens the web interface for Claude Platform on AWS, sees the current throughput caps without trouble, and finds no way to ask for more.

On the Claude Console **Rate limits** page, viewing limits bypasses IAM action checks, but **Request higher limits** does not. Three things are required: the Admin role in the Claude Console, `ListAccountRateLimitIncreaseRequests` to see the button, and `CreateAccountRateLimitIncreaseRequest` to send the request. Both actions are account-scoped, so a statement whose `Resource` is a workspace ARN does not grant them.

```json
{
  "Effect": "Allow",
  "Action": [
    "aws-external-anthropic:ListAccountRateLimitIncreaseRequests",
    "aws-external-anthropic:CreateAccountRateLimitIncreaseRequest"
  ],
  "Resource": "*"
}
```

Neither action has a public API route, so the request is sent from the Claude Console page.